**`disable-model-invocation` in Claude Code slash commands**

`disable-model-invocation` is a boolean field in the YAML frontmatter of a Claude Code slash command file, and its default is false. Setting it to true prevents the SlashCommand tool from calling the command programmatically.

```yaml
---
disable-model-invocation: true
---
```

The command-development skill in Anthropic's plugin-dev plugin, found in the anthropics/claude-plugins-official repository, gives one condition for using it: the command should only be invoked manually.